**Q: One session on our Claude Code self-hosted runner peaked at 300 processes and threads. What limit should we set?**

It depends on how many sessions share the limit. For one runner's Pod, container, or systemd unit, multiply the peak by the runner's `--capacity`, the cap on simultaneous sessions: at `--capacity 4`, that is 1,200. If several runners share the limit, multiply by their capacities added together. Next, add the peak of anything else under the same limit, such as a second container in the Pod. Set the limit above that total; 2,400 would allow builds needing twice as much. Going higher accommodates heavier builds, while going lower halts a fork bomb sooner. Self-hosted environments are in public beta on Team and Enterprise plans.